**Which tools Telegram channel setup declares**

Saving a Telegram bot token for Claude Code involves printing a directory path, creating that directory, reading and writing a small file, and setting the file's permissions. The skill that does this declares six allowed tools: Read, Write, `Bash(ls *)`, `Bash(mkdir *)`, `Bash(echo *)` and `Bash(chmod *)`. Bash therefore appears only with those four patterns. This declaration belongs to `/telegram:configure`, the setup skill of the Telegram plugin in Anthropic's claude-plugins-official GitHub repository.